To prevent runaway completions, every MCP (Model Context Protocol) sampling request, in which a server asks the client for LLM output, has to name an upper limit on the tokens to sample. The figure is a requested ceiling rather than a promised length, because the client MAY sample fewer. The field that holds it is `maxTokens`, a required number in `CreateMessageRequestParams` for `sampling/createMessage`, written for example as `"maxTokens": 1000`. SEP-2577 deprecates this request from protocol version 2026-07-28.